The rounding principles in the pitch-deck skill's `calculation-standards.md`, a file of the Pitch Agent plugin in Anthropic's anthropics/financial-services repository, number four. Rounding should not materially change a figure, so smaller values call for finer precision. Consistency matters more than precision, which means similar figures get the same rounding. A range is rounded down at its low end and up at its high end. Summary statistics such as the mean and median match the precision of the input data.